**Why a web search answer can look incomplete**

An application that displays only the first or last piece of text from a Messages API response may show a fragment of the answer when Claude has been searching the web. The cause is the layout of the response: the answer can be split into parts, with searches placed between them. Collecting all the parts and joining them produces the full reply. Those parts are the response's text blocks, and code that uses the `web_search` tool should gather every one.